A developer building a real-estate comparison agent keeps one listing per tab. She wonders how Claude can tell which listing a result came from when an action targets a background tab while another tab is in front.

The browser use tool (`browser_toolset_20260801`) answers this in its `Tab Context` footer, which the API adds to a result that carries both text and a `browser_state` block (the application's report of open tabs). The footer has a line such as `- Executed on tab_id: tab-1`, naming the tab that the call ran on.

The API picks that value by a simple rule. If the call's input included a `tab_id`, that tab is named. Otherwise the active tab is named, meaning the entry marked `"active": true` in `tabs`. So a call with `tab_id` `tab-2` shows `tab-2` even when `tab-1` is active.